**Q: Claude got FedRAMP High authorization on Google Cloud back in 2025, right?**

Yes. On April 2, 2025, Anthropic published an article titled "Claude on Google Cloud's Vertex AI: FedRAMP High and IL2 Authorized." It announced two authorizations: Claude was authorized for FedRAMP High workloads and also for IL2 workloads. Both applied to Claude on Vertex AI, the Google Cloud platform named in the announcement. Anthropic said that this enabled federal agencies and defense organizations to use its models while meeting strict compliance requirements. When you cite the announcement, keep the platform attached to the claim, since it concerned FedRAMP High and IL2 workloads on Google Cloud's Vertex AI specifically.